**Q: So once we turn on the Claude Platform Compliance API, we'll be able to see every interaction our people have with the model, right?**

No. The Compliance API on the Claude Platform, as announced on March 30, 2026, does not log inference activities, such as user interactions with the model or model activities. What it records are organizational audit events. Its two categories, admin and system activities and resource activities, together cover user login and logout events, account setting updates, workspace changes, and other events of that kind. You would see that a user logged in or that a workspace changed, but the user's exchanges with the model would be absent.